Every `com.anthropic` artifact of the Claude Java SDK is included in the license change that comes with Claude API version `2026-10-21`. Starting with the first Java SDK version that uses this API version, the artifacts are under the Apache License, Version 2.0. Earlier versions remain MIT licensed, and the change requires no edits to code.